**Q: What does `view` do on `anthropic_beta_bedrock_memory`, and what's the default?**

In the Anthropic Terraform provider, `view` is an optional String on the `anthropic_beta_bedrock_memory` data source that controls whether a `memory` or `memory_version` in the response includes its `content`, the text of the document. It accepts two values, "basic" and "full".

The default depends on the kind of operation. Retrieve operations default to `full`, while list, create and update operations default to `basic`. Choosing `full` carries a limit for listing: list operations then return at most 20 items per page.

```hcl
data "anthropic_beta_bedrock_memory" "notes" {
  memory_store_id = "memstore_..."
  memory_id       = "mem_..."
  view            = "basic"
}
```